Editing a `resource` block so that its type changes from `anthropic_workspace` to `anthropic_beta_workspace`, with no other step, does not move the workspace in the Anthropic Terraform provider. The resulting plan has one of two outcomes. While `deletion_protection` is on, the plan fails. Otherwise, it archives the existing workspace and creates another one.